**Valid range and scope of the advisor tool's `max_tokens`**

On the advisor tool definition (`advisor_20260301`, beta on the Claude Messages API), `max_tokens` limits how much the advisor model outputs when the executor model consults it. The minimum value is 1024. Setting it above the advisor model's own output cap returns a 400 error. The cap applies to each advisor call independently, so it is not shared across calls in the same request. This Python example uses the minimum:

```python
tools = [{"type": "advisor_20260301", "name": "advisor", "model": "claude-opus-5-6", "max_tokens": 1024}]
```